**Decision guide: should a product add Sign in with Claude?**

Sign in with Claude (beta) lets people use their Claude account as a login for another company's application. These questions help a team judge the fit.

*Is the goal more sign-ups?* The feature offers three benefits. People can become users from inside Claude when they add a connector that has a Verified listing. Fewer newcomers abandon registration, since they have no separate login to create. One account then works in both the connector and the app or website.

*Is the goal to have customers cover Claude usage?* Then sign-in is the wrong tool. When a user approves a sign-in, the app gains no right to use Claude on that user's behalf and no right to bill them. Customers paying for Claude usage in a product is handled by Linked billing, a distinct feature.

*Does the team have the required organization?* The developer needs a Claude Console organization on the first-party Claude API, `api.anthropic.com`.

*Could Claude be the only login?* It should not be. Certain people in Claude Enterprise organizations are unable to sign in with Claude, including some who registered that way before. Each account needs a second route in.

*Can the product absorb change?* As a Beta Service, Sign in with Claude is prerelease software whose endpoints, parameters and behavior can be altered during the beta, and it may be unsuitable for production. Its use falls under the Service Specific Terms and the team's agreement with Anthropic, for example the Commercial Terms of Service.